**Glossary for advisor tool agent loops (Claude Messages API, Python)**

These terms apply to the advisor tool, in beta on the Claude API, Claude Platform on AWS and Claude Models on Google Cloud (Anthropic managed), with the `advisor-tool-2026-03-01` header.

**Executor and advisor.** The executor is the faster model handling the task. The advisor is the higher-intelligence model it may consult for a plan or course correction.

**Nudge.** A brief reminder appended as `{"role": "user", "content": NUDGE_TEXT}` when the executor has made no advisor call. Its text asks the executor to consult before committing to an approach if a design decision is non-obvious or a failure mode has not been ruled out.

**`advisor_called`.** A flag that remembers, across turns, whether a consult has happened. The nudge is sent only while it is false.

```python
advisor_called = advisor_called or any(
    block.type == "server_tool_use" and block.name == "advisor"
    for block in response.content
)
```

**`pause_turn`.** A `stop_reason` meaning a server tool is still pending. The loop appends the assistant content unchanged and sends the request again so the API can finish the call.

**`tool_use`.** A `stop_reason` meaning the executor wants client tools run. The loop runs them and appends their results. Every other stop reason, including `end_turn` and `max_tokens`, ends the loop.

**`MAX_TURNS`.** The loop's own cap on iterations, 10 in Anthropic's example.

**Premature consult.** An advisor call made before the executor has read the problem or gathered context, which can crowd out a better-timed call. It is the nudge's timing hazard. In Anthropic's turn-2 tests, 98 percent of Claude Haiku 4.5 attempts called immediately, and workloads whose first call usually came at turn 7 or later saw a correlated decline of 3 to 4 percentage points in task performance.